A partner reads the first diligence draft Claude produced and has two complaints. The headings don't follow the layout his clients are used to, and with limited time he can't tell which entries deserve a check first.

Both have a simple remedy in Claude Cowork. For the layout, he drops a prior diligence summary that he likes into the working folder, the local folder added in the Claude desktop app that already holds the request list and summary template. Claude matches that example's structure and headings. For the checking order, he adds one phrase to the diligence prompt:

```
flag anything you're not confident about
```

The flagged entries tell him which ones to verify first against the cited documents.